**`companyAnnouncements` setting in Claude Code**

`companyAnnouncements` is a setting in Claude Code, Anthropic's agentic coding tool that lives in the terminal. It is used for displaying announcements on startup. The setting was added in version 2.0.32, whose changelog entry has one other item: output styles were un-deprecated based on community feedback.